**Q: QuickBooks isn't connected. Which export do I need for the close?**

A: You need two separate exports: the Profit & Loss report and the Transaction Detail by Account report. That is the fallback that the `month-end-prep` skill in Anthropic's Small Business plugin sets when the QuickBooks connector is missing. The skill tells Claude to ask for both reports by name, because one file will not carry both. It warns that asking for "a QB export" yields only one of them and forces a second round trip. The pair matches what the close pulls from a ledger: the month's P&L and its register of transactions.